After installing an add-on for her handheld maker kit, a data analyst sees three new commands and is unsure which one to run first.

The cwc-makers plugin for Claude Code, which onboards the Code-with-Claude Makers Cardputer kit, has three user-invocable components:

- `/maker-setup`, a slash command defined in `commands/maker-setup.md`, clones the `moremas/build-with-claude` repository and runs full onboarding.
- `/m5-onboard`, a skill in `skills/m5-onboard/`, is the full provisioning playbook.
- `/cardputer-buddy`, a skill in `skills/cardputer-buddy/`, is for iterating on apps after onboarding.

She should start with `/maker-setup`, because it is the intended entry point. She does not have to remember to call the two skills later: although she can invoke them herself, Claude also triggers them automatically when they are relevant.